**Q: While paging through `resources/list` on an MCP server I saw one item twice and another went missing. I assumed the pages formed a single snapshot. Is this a bug?**

Not necessarily, because the pages aren't promised to be a snapshot. The Model Context Protocol proposal SEP-2549 (created 2026-04-09, status Final) gives no cross-page consistency guarantee for paginated list results. Each page is cached independently, and if the underlying data changes between page fetches, clients may observe duplicates or gaps. HTTP paginated APIs have the same trade-off.

A client that requires a consistent snapshot of the full list SHOULD re-fetch from the beginning, without a cursor. SEP-2549 captures the accepted design, and the current MCP specification is the authoritative reference.